**Design note: how organization settings gate Claude Design on Team and Enterprise plans**

Claude Design in Claude is built on artifacts. With artifacts off, members can't create designs in Claude, can't move anything from the standalone site (claude.ai/design), and don't see the "Claude Design lives here now" banner. The controls are in Organization settings > Artifacts.

| Setting | Purpose | Default |
|---|---|---|
| Artifacts | Required by the settings below | On |
| Design systems (under Templates) | Moving and creating design systems | On for Team, off for Enterprise |
| Design and Slides (under Templates) | Creating new designs and slide decks | On |
| Organization-wide sharing | Sharing moved work with the whole organization | On |

Enterprise plans with custom roles add a second layer: each role needs these permissions too, which the role editor lists under Artifacts. An organization can therefore enable artifacts only for the people who use Claude Design. Roles decide who can create and move design systems, and one can't move if its owner's role lacks design systems. Roles don't hide a design system shared with everyone.

Turning Design systems off deletes nothing. Design systems don't move, nobody can pick one for new decks, designs, or chats, and no default applies. Existing ones still open from their links, except under the HIPAA-ready configuration, where they stay closed until the setting is on again. "Move everything," the organization-wide move, still carries projects and templates. Once an Owner turns the setting on, "Move what's left," in the Artifacts page banner or the Claude Design menu, picks up the remainder.

An organization's default design system that moves and is shared with everyone also becomes the default in Claude, unless one was already set there.